**Keeping the user in control of a model's actions in MCP**

A model connected through the Model Context Protocol (MCP) can request real actions, including writing to a database or modifying a file. People still need to stay in control of what is done for them. One thing that helps is asking the user to agree ahead of execution. In MCP this is user consent for tools: a tool may require it prior to running.